An esports league's match-recap writer, built on Anthropic's TypeScript SDK, aborts a whole batch whenever one call returns `401`. The failures line up with the back end's token renewals, so the developer has been restarting the sandbox each time.

No restart is needed. The agent calls Claude with the league's Linked billing OAuth access token (Claude Platform OAuth, beta), read from a credentials file in the sandbox. Within a few minutes of a refresh, the earlier token draws a `401`. With the TypeScript SDK on its own, and equally with the C# SDK, that single request fails and isn't resent. The agent's code should send the same request one more time, because the following request uses the new token from the file.